# Design note: unfinished UserPromptSubmit checks in Claude Code and the Agent SDK

A `UserPromptSubmit` hook examines a prompt before Claude processes it. When the check doesn't finish, the outcome depends on why it stopped and on the kind of hook. In this note, failing open means that the prompt reaches Claude anyway.

## Timeout of a command, HTTP or MCP tool hook

These hooks fail open by default. At the timeout, 30 seconds unless the hook entry's `timeout` field says otherwise, Claude Code cancels the hook and drops its output, including any `additionalContext`. Claude receives the prompt without that context. The transcript carries a notice stating which hook timed out, which timeout fired, and that the output was discarded. Setting `onFailure: "block"` blocks the prompt in this situation. A command hook run with `async: true` falls outside this behavior.

## Timeout of an Agent SDK callback hook

A callback hook has the opposite default. When it reaches its timeout, the prompt is blocked and a message names the hook and the timeout. The reasoning is that a callback on this event can be acting as a policy gate, and such a gate must not fail open. Only the prompt is stopped, and the session continues.

## Interruption by the user

Pressing `Esc`, or otherwise interrupting the session while hooks are still checking, ends the check, and Claude never gets the prompt. Text typed at the terminal goes back into the prompt input. Resending it runs the hooks on it again.

One race has its own rule. A hook may block the prompt at the same instant as the interrupt, and in that case the prompt remains blocked. You see the hook's block message, and the text does not come back to the input.